"If there's no reason given, it wasn't declined," reads a code comment in a hotel concierge chatbot built on the Claude API. The bot decides that Claude refused a request only when the `explanation` field holds text. Some guests get silence instead of a reply, and the developer's workaround of resending the request to obtain a reason never produces one.

The check is on the wrong field. A refusal, which is a request that Claude declined, does not always map to a named category. In that case both `category` and `explanation` are `null`, and a retry doesn't change that.

The concierge bot should branch on `stop_reason` and treat the value `refusal` as the signal. It also needs wording of its own for the guest, such as "I can't help with that request," because the response may supply no text to display.